**Add a statement or replace one?**

*To restrict our Claude encryption key in AWS KMS to certain workspaces, do I just append a new statement below the existing policy?*

The change is a replacement. To limit an AWS KMS customer-managed encryption key (CMEK) to specific Claude workspaces, swap the `AllowAnthropicCMEKCrypto` statement in the key policy for a version whose condition includes compartment IDs, the identifiers for workspaces:

```json
"Condition": {
  "StringEquals": {
    "kms:EncryptionContext:anthropic:org_uuid": ["<ORGANIZATION_UUID>"]
  },
  "StringEqualsIfExists": {
    "kms:EncryptionContext:anthropic:compartment_uuid": ["<COMPARTMENT_UUID>"]
  }
}
```

Fill in your Anthropic organization ID and the compartment ID of every workspace that uses the key, since an unlisted workspace can't use it. A key that already protects data needs one more statement in addition to this replacement.